Picking a Claude model for desktop control means choosing among five families. Haiku offers `claude-haiku-5-5` and `claude-haiku-4-5-20251001`. Sonnet offers `claude-sonnet-5-6`, `claude-sonnet-5-5`, `claude-sonnet-5` and `claude-sonnet-4-6`. Opus offers `claude-opus-5-6`, `claude-opus-5-5`, `claude-opus-5`, `claude-opus-4-8`, `claude-opus-4-7`, `claude-opus-4-6` and `claude-opus-4-5-20251101`. Fable has `claude-fable-5-2`, `claude-fable-5-1` and `claude-fable-5`, and Mythos has `claude-mythos-5-2`, `claude-mythos-5-1` and `claude-mythos-5`. Some take only one tool version; Claude Sonnet 4.6 works solely with `computer_20251124`. All 19 support some version of the computer use tool.